`mcp dev mcp_server.py`, a command used with the Python MCP (Model Context Protocol) SDK, starts a development server and prints a local URL for opening the MCP Inspector in a browser.

```bash
mcp dev mcp_server.py
```

In the Claude Academy example, which was captured with version 1 of the Inspector, the terminal reports two things: a proxy server listening on port 6277, and the MCP Inspector up and running at http://127.0.0.1:6274.